Suppose a developer has several unrelated research tasks to process in parallel, or a single question that needs no background, or wants every request to start from a clean context. None of these jobs benefits from conversation memory, since no task relies on the result of another. The matching tool in the Claude Agent SDK for Python is `query()`, which treats each call as an independent, stateless interaction.